A law school clinic's own compliance and its evaluation of students are the two reasons given for keeping approval logs as clinic records. Such a log shows that student work was reviewed, before reaching a client or court, by an authorised legal professional in the clinic's jurisdiction, whether a licensed attorney, solicitor, barrister or another such professional. That reasoning comes from the `supervisor-review-queue` skill in Anthropic's Claude for Law School Clinics plugin, under which each action in the queue is logged.